**Quoting from text, a STEP file, or a repeat order**

A part described only in text can be modeled, using the calls of the drawing-based path C2, but each dimension is tagged `from_text` and the result is a ROM (rough order of magnitude), never a firm quote. A STEP file arriving without a drawing is imported and read rather than generated, although that import through the connector is unverified. A repeat part needs no build; pricing comes from its routing or actuals after the Gate 3 estimator review, or it becomes a question back. The rfq-to-quote skill in Claude for Manufacturing names these geometry paths `A`, `C1` and `none` respectively.